A Python developer maintains a documentation-site agent and has just added reminders that should expire after one step. She needs to know how the request itself should look now.

The reminders are turn-scoped system messages: `role: "system"` entries in `messages` with `clear_at: "next_user_message"`, which the Claude API clears once a later user message exists. Because they are in beta, a Claude Fable 5.1 request that uses them goes through the beta client of the Python SDK, with the beta name in `betas`:

```python
import anthropic

client = anthropic.Anthropic()

response = client.beta.messages.create(
    model="claude-fable-5-1",
    max_tokens=16000,
    betas=["mid-conversation-system-clear-at-2026-08-21"],
    tools=tools,
    messages=messages,
)
```

Here `tools` is her list of tool definitions, and `messages` is the conversation so far, including the turn-scoped entries. Matching types such as `BetaMessageParam` and `BetaToolParam` come from `anthropic.types.beta`.